**Interview prep: "Explain how you would make Claude credit your company's documents"**

A strong answer starts with the goal. In a RAG (Retrieval-Augmented Generation) application, your code retrieves passages and Claude answers from them, and readers want to know which passage backs which sentence. Search result content blocks in the Claude Messages API handle that attribution. Claude cites your material the way it cites web search results, and each citation names the `source` and `title` that you attached to the passage.

Next, describe the two delivery routes. Content that is already fetched or cached can go straight into a user message as `search_result` blocks. Content that has to be looked up at runtime comes back from a custom tool inside its tool result, which is the dynamic RAG case.

Expect a follow-up on the tool route. With the Python SDK and claude-opus-5, it costs two `client.messages.create` calls. Call one carries the user's question and `tools=[knowledge_base_tool]`, where `knowledge_base_tool` is your definition of a tool named `search_knowledge_base`. Call two resends that `messages` list with two additions: Claude's assistant turn (`response.content`), then a user message whose `tool_result` contains the search results. If the interviewer asks how to guarantee the lookup, add this to call one so that retrieval happens every time:

```python
tool_choice={
    "type": "tool",
    "name": "search_knowledge_base",
    "disable_parallel_tool_use": True,
}
```

The last question is usually about prompting, and the short answer is that none is needed. On a supported model such as claude-opus-5, with citations enabled on the blocks, you ask the question and citations show up on the response's text blocks that draw on your content. That holds for both routes.